`daily-outreach-todo` is one of the skills in the XO Medtech plugin for Claude. It works through today's outreach to-do list for an XO Medtech campaign, taking one contact at a time. The skill is meant for moments when the user asks what outreach is due, or wants to work their sequence or follow-ups.